Claude Platform on AWS changes one step in SDK code: how the client is built. From then on the AWS client is used just like `Anthropic()`, whether the call is `client.messages.create(...)` or one of the beta `client.beta.sessions.*` methods, and model IDs stay bare. In Python:

```python
from anthropic import AnthropicAWS

client = AnthropicAWS()  # in place of Anthropic()
client.messages.create(
    model="claude-sonnet-5-6",
    max_tokens=1024,
    messages=[{"role": "user", "content": "Name three rivers."}],
)
```